A program running directly on a Mac cannot reach the network of Docker Desktop's Linux VM, and that is where Anthropic's openshell-policy quickstart puts its containerized NVIDIA OpenShell gateway. The tools therefore run next to the gateway: the OpenShell CLI, OpenShell's prover, the `ant` CLI and the quickstart's agentpolicy code. Their home is called the ops container, which mounts the repository at its own path. Prefixing a command with `scripts/ops` executes it there, as in this status check:

```sh
scripts/ops openshell status
```